The additional system prompt in Claude API structured outputs explains the output format to Claude. It arrives automatically; the developer doesn't write it. Structured outputs are the feature that makes a response follow a schema, for example one sent in `output_config.format`. This extra prompt raises the request's input token count slightly, and its tokens cost the same way that any other system prompt's tokens do.